Nineteen end-to-end tasks score the Tamberwick Home support agent in Anthropic's single-agent-loop-kit example. A task is judged both on the actions the agent took and on the message it gave the customer. The signed-in customer for each task is recorded under the key `customer`. All nineteen sit in one file inside `examples/support-desk`, named `evals/golden.jsonl`.